The post-rollback check for self-hosted Claude Managed Agents confirms that the old release works before real traffic returns. Begin by restarting any port-forward and any workers that you stopped during the rollback. Next, start a session and ask the agent to run a command. A command that runs is the signal to start your clients again. When the check fails, or when an earlier step of the rollback failed, troubleshoot the deployment instead of bringing clients back.